**How early can I find out whether my grader is scoring the wrong thing?** I've got an eval in progress for a Claude app that drafts emails, and the rubric reads fine to me.

You can find out as soon as the grader runs, well before the full eval. Take a handful of cases, around five, grade them, and put each grade beside the output that earned it. A rubric, meaning the list of criteria the grader scores against, can seem sensible in the abstract and still turn out to reward behavior you don't want. Rereading the criteria won't expose that, because the only way to catch it is to look at what the grader actually does with real outputs.